# Pre-release checklist for a Claude Code plugin's directory

Before publishing a Claude Code plugin, compare its files against what Claude Code loads by default.

- [ ] **Configuration files are where Claude Code expects them.** Unless the manifest points elsewhere, MCP servers are read from `.mcp.json`, LSP servers from `.lsp.json`, hooks from `hooks/hooks.json`, and the monitors array from `monitors/monitors.json`. All of these paths are relative to the plugin root. The manifest itself, if you include one, is `.claude-plugin/plugin.json`; a plugin can go without it.
- [ ] **Each skill has its own folder.** The pattern is `skills/<name>/SKILL.md`. A root-level `SKILL.md` loads as a single skill when the plugin has neither a `skills/` directory nor a `skills` key.
- [ ] **New work uses skills.** The `commands/` directory takes flat Markdown command files, but `skills/` is the preferred choice for a new plugin.
- [ ] **You know which skills will load from the marketplace.** A `skills` key in the manifest adds to the default `skills/` directory. A marketplace entry behaves differently when its `source` is the marketplace root and it lists particular `skills` subdirectories: only the listed ones load, and the default directory goes unscanned.
- [ ] **A `bin/` directory fits your audience.** It puts executables on the Bash tool's `PATH` for as long as the plugin is enabled, letting Claude run them as bare commands. A plugin that has this directory isn't installed by claude.ai or Cowork, including when it is distributed through claude.ai organization settings.